Leila volunteers on an open-source project and wonders what happens if she adds an AI safety review of third-party plugins to the pipeline before anyone has set up an API key. With the `scan-plugins` composite action from anthropics/claude-plugins-community, the missing key is handled: the action uses the `ANTHROPIC_API_KEY` secret and becomes a graceful no-op if that secret is unset.

`scan-plugins` is the policy layer of the repository's three plugin marketplace CI actions. It performs a Claude-based safety review of changed external plugins, and it is non-blocking by default. The gating role belongs to a different action, `validate-plugins`. The permission `scan-plugins` needs is `contents: read`.

To get actual reviews, Leila sets `ANTHROPIC_API_KEY`. She should also know that the repository is deprecated and will be archived and then deleted.